**Letting edits through while still reviewing other commands**

When Claude Code edits files and runs `mkdir`, `mv`, or `rm` without asking, yet still stops for your permission on other commands, it is behaving as Auto-accept mode specifies. This permission mode fits someone who doesn't want to confirm each file edit or common filesystem command but does want a say over everything else Claude runs. Shift + Tab moves you into or out of it.